A public library network emails its branch managers an overdue-items digest each night. The developer's workaround is a timer on an old office machine that wakes up, creates an agent session and sends the opening instruction. If that machine is switched off, nothing goes out.

Claude Managed Agents, where Anthropic hosts the agent loop and each run is a session, handles recurring jobs with a deployment. The developer calls `deployments.create()` once and supplies two things: a `schedule`, which sets when the job fires, and `initial_events`, the events each run starts from. On every firing, the deployment creates the session autonomously.

The library's code therefore skips the per-session kickoff entirely. It sends no `user.message` or `user.define_outcome` event of its own each night, and the timer on the office machine can be retired.